A developer at a property management company labels each agent session with a building code and a ticket number, and mirrors those labels in her own database. After a colleague wiped the labels from one session, her mirror kept showing the old ones, because her code treats an empty value as "nothing changed."

In Claude Managed Agents on Amazon Bedrock (beta API), these labels are the session's `metadata`, a map of strings that can appear on the `session.updated` event. When the field has entries, it is the session's full metadata after the update, and she can overwrite her copy with it.

An absent field or `{}` is ambiguous: the metadata either did not change or was cleared, and the event does not tell her which. In that case she should read the session to get its current metadata and store what it returns.